Switching SDK languages doesn't help a team whose ready-made sandbox worker is unsupported on Claude Models on Google Cloud (Anthropic managed). Moving from the Python worker to the TypeScript or Go one, or to the worker in the `ant` CLI, meets the same restriction. What works for self-hosted sandboxes (beta) in Claude Managed Agents is code that you write yourself, granted the IAM roles and permissions for environments, and calling the Environments Work endpoints directly.